An operations analyst's tool studies meeting video on a modest office PC. It can't keep up, and frames keep disappearing. She needs the analysis more than she needs a sharp picture.

The Zoom plugin's raw video capture guide for the Zoom Windows Meeting SDK lists four remedies for performance issues and dropped frames. The first is lowering the resolution, which the guide says reduces CPU and bandwidth use, and it describes 360p as good for analysis:

```cpp
videoHelper->setRawDataResolution(ZoomSDKResolution_360P);
```

The second is processing frames in a separate thread, and the third is using a frame queue or buffer. The fourth applies if processing is slow: skip frames and handle only every 2nd or 3rd one.

The data volume explains the strain. At 30 fps, 720p produces about 41 MB per second and 1080p about 93 MB per second.